Setting up the native bridge for Zoom Virtual Agent on Android or iOS involves an injection and three callbacks. The callbacks to wire are `exitHandler`, `commonHandler` and `support_handoff`, and the injection, done on readiness, is `window.zoomCampaignSdk.native`. Both instructions appear under "Native Bridge (Android/iOS)" in the Virtual Agent 5-Minute Runbook, a checklist that the partner-built Zoom plugin carries in the anthropics/knowledge-work-plugins repository on GitHub.